The first batch of cloud sessions that a Claude Enterprise client receives from the Compliance API holds the most recently created ones, and older sessions follow in later batches. This reverse chronological order is the default, `order_by=created_at`, on `GET /v1/compliance/apps/sessions/remote`. A batch contains up to 100 sessions unless `limit` is changed, and 500 is the ceiling. To continue, copy `next_page` into `page`, and stop once `next_page` comes back `null`.